# Handoff memo: maintaining our ZDR eligibility job on the Claude API

You're inheriting the job that keeps our zero data retention (ZDR) records in step with Anthropic's eligibility list. The list is one way to check which end customers (the companies we serve) may be offered ZDR on the models the check covers. Each eligible company has a user profile (`uprof_...`) carrying a mark: the `efs_edc_20261119` key in `policy_attestations`.

**Spotting a change.** Anthropic adds and removes companies, and every such change is published as a new version with its own `elst_` ID. The job repeats the first request of the API download procedure and compares the ID that comes back with the one we stored. Matching IDs mean there is nothing to fetch. Different IDs mean we download the new file.

**Using the new file.** Match it only against end customers we haven't marked yet. Please don't add a loop that re-marks everyone. Publishing or retiring a version has no effect on existing marks, so resending them isn't needed.

**Leaving profiles alone.** One end customer should stay on one user profile, and that profile is never reused for another company, since a mark covers only the customer we checked. When a change can't be avoided, the ceiling is one change in any 30-day period.

**Replacing a profile.** This is a case where an already-marked customer needs a mark written again. The order is:

1. Mark the new profile through `POST /v1/user_profiles/{id}` with the `platform-efs-attestation-2026-11-05` beta.
2. Start sending the new profile's ID on that customer's requests.